**Decision guide: where to look for a skill, a spec or a plugin**

The skills README in the GitHub repository anthropics/claude-code-playground, a collection of Claude Code setups, skills and demos from Anthropic DevRel, points readers to different places depending on what they need.

**Do you need the Agent Skills spec?** Go to anthropics/skills, which the README identifies as the repository where the spec lives.

**Are you looking for official example skills?** They are in anthropics/skills as well, according to the same README.

**Do you want a plugin that you can install?** The README directs you to anthropics/claude-plugins-official for installable plugins.

**Would you like to see skills that the DevRel team uses itself?** Open the `skills/` directory of anthropics/claude-code-playground. It is organized as one folder per skill. Inside a folder you will find `SKILL.md` together with any supporting files, which make up the skill, and a README based on `_template/README.md`. Keep in mind that these skills are not part of the official plugin marketplace, that the playground is not an official Anthropic product, and that its entries have no support and no guarantee of still working.

**Has a playground skill gone from the directory?** The two other repositories are reasonable places to check, because the README says that skills shared in the playground may later move to anthropics/skills or anthropics/claude-plugins-official.